Replay Theater, a Claude Code mod for reviewing the last turn's file edits, changed between idea and build. The original idea had its pane open by itself after each turn. The built mod displays a one-line hint above the prompt instead, and the pane opens only when the user asks for it, either with the Replay button or with the slash command:

```text
/replay
```